The Messages API response `id`, a `msg_...` message ID returned in every response body, works as a join key for Access Transparency. Log it together with internal metadata such as the application, end user, or conversation that produced the request. When an `anthropic_access` event reports that an Anthropic reviewer viewed content, its `resource_details.id` carries the same ID, and the matching log row identifies exactly which request was viewed and where it came from.